`verified_against` is the `SKILL.md` frontmatter field that tells the legal-builder-hub plugin (Anthropic's claude-for-legal repository) where a skill author checked bundled references. It must be a list of URLs with at most 10 entries of at most 2,048 characters each. Every URL must use `https://` (or `http://`) and have a hostname, with an optional path. Query strings and fragments are stripped before display.

```yaml
verified_against:
  - https://www.ecfr.gov/current/title-16/part-312
```